# Letter to a new teammate: house rules for our Python agent on the Claude API

Welcome. You'll own the tool loop of our travel-planning agent, so here is what to protect.

Claude's responses can start with thinking blocks, which hold its reasoning. When we send tool results, the request has to include every thinking block from the turn in progress. We meet that requirement with one line of Python, where `response` is the previous Messages API response:

```python
messages.append({"role": "assistant", "content": response.content})
```

The content goes in whole, unchanged, as one assistant message. Please resist tidying it. A tempting rewrite keeps blocks of type `thinking`, `text` and `tool_use` and throws away the rest. It misses `redacted_thinking`, a block of encrypted data with no text that the API can return after redacting some reasoning for safety. Nothing warns you when such a block disappears, and the turn breaks.

Three placements will earn you a 400 error: a thinking block inside a `user` message, `cache_control` attached to a thinking block, and a request whose last element is a thinking block. A block that `max_tokens` truncated is less fragile than it looks, because the API accepts it once a `user` message follows.

Be careful with everything above the blocks as well. On models with preserved thinking, each block is bound to the system prompt, the tools and the messages before it, so think twice before swapping the tool list midway through a conversation.

Finally, a note on replaying saved sessions elsewhere. A block's `signature`, the encrypted full reasoning, works across platforms. For some models, however, a block works only in the account that produced it or in a linked account.